**`allowed_inference_geos` in `anthropic_workspace`**

`allowed_inference_geos` is a read-only List of String inside `data_residency`, the nested attribute that holds data residency configuration on the Anthropic Terraform provider's `anthropic_workspace` data source. It lists the permitted inference geo values for the Workspace, and 'unrestricted' means that all geos are allowed. In this data source, the API value "unrestricted" is represented as a one-element list:

```
["unrestricted"]
```